**We've had a job calling the Admin API to archive MCP tunnel certificates for a while. Can we leave it running indefinitely?**

You can't count on that. The Claude Admin API endpoint `POST /v1/organizations/tunnels/{tunnel_id}/certificates/{certificate_id}/archive` is deprecated and will be removed after a migration window, because `/v1/tunnels` on the Claude API supersedes it. Your existing job keeps working during that window with the `anthropic-beta: mcp-tunnels-2026-05-19` header and the `org:manage_tunnels` scope, but once the endpoint is removed it will have nothing to call. Plan a move to `/v1/tunnels`, which uses the `anthropic-beta: mcp-tunnels-2026-06-22` header and a WIF token with the `workspace:manage_tunnels` scope.